Removing bottlenecks, adding helpful insights and preemptively escalating to get support are uses of AI that teams can layer on top of the way they already collaborate, rather than redefining their work from first principles. Adopting AI within existing work and processes is, on this argument, the most effective approach. The argument appears in Anthropic's customer story on Asana and belongs to Eric Pelz, Asana's Head of Technology for AI.